**The `anthropic` package on PyPI**

`anthropic` is the name under which the Anthropic SDK for Python is published on PyPI, the Python Package Index. Installing this package adds the library that gives Python applications access to the Claude API. The install command uses pip:

```sh
pip install anthropic
```

After installation, the same name appears in imports, as in `from anthropic import Anthropic`. The package needs Python 3.10 or later.